**I shared a Claude chat yesterday and kept working in it today. The person I invited says the new messages aren't there. Isn't it supposed to sync live?**

It doesn't sync. Inviting someone to a Claude chat gives them a snapshot, a fixed view of the conversation as it was when you shared it, so later messages stay invisible to them.

To bring them up to date, open the chat's share dialog on claude.ai and click "Update shared chat." The current state of the chat then replaces the old snapshot. That replacement applies to everyone who has access, so each person you invited will see the newer messages, not only the one who asked.